The security center, a beta page in Claude Enterprise's Organization settings, supports a shared review of an organization's Claude security settings. Owners and the Primary Owner can work through that review together using attestations. With attestations they record the state of each control and accept risks, and both activities happen in one place.